`listen_addr: ":8080"` sets the port of the proxy in the MCP tunnels quickstart on Claude Platform (research preview). The other tunnel container, `cloudflared`, targets that port and takes the tunnel token from the `TUNNEL_TOKEN` environment variable, as these lines of its Compose service show:

```yaml
command: tunnel --no-autoupdate run --url http://localhost:8080
environment:
  - TUNNEL_TOKEN
network_mode: "service:mcp-proxy"
```

The tunnel's domain goes elsewhere, into the `tunnel_domain` field of the proxy config.